**Q: I've built query UIs before, and the fiddly parts are always WHERE conditions and join types. How does the Playground plugin's data-explorer template suggest handling them?**

The data-explorer template, part of the Playground plugin for Claude Code, treats both as row-based controls in its interactive HTML pages. For filter or condition rows, it recommends an Add button that creates a row of dropdowns plus an input. Its example is "WHERE column op value", where op stands for the operator. Join type or aggregation gets a dropdown per row. The example choices are INNER/LEFT/RIGHT for joins and COUNT/SUM/AVG for aggregation, so each row carries its own selection.